`aio-aggregation-reconciliation` is one of the Agent Skills in the AEO & AI Overview Optimizer plugin by Automations.app, listed in the Claude plugin marketplace. Its job, as the listing describes it, is to reconcile Search Console generative AI totals that do not match across chart, page, country, device and date. It does this by making the canonical, aggregation, row-limit and date scope explicit.